# Decision guide: connecting GitHub for Claude Code cloud sessions

Working in a GitHub repository from a Claude Code cloud session requires a GitHub connection. If claude.ai/code shows nothing but a GitHub login button, you have three ways forward.

**Connect in the browser.** Choose this if you don't use the GitHub CLI (`gh`). Access to a private repository then depends on the Claude GitHub App, and the repository is listed only when the app can reach it. Install the app from https://github.com/apps/claude/installations/new on the account or organization that owns the repository and grant it that repository. You can also ask an organization owner to install or approve the app.

**Run `/web-setup` in the Claude Code CLI.** This suits people who already use `gh`. Sessions can then reach any repository your `gh` token can access, without the app. To investigate a missing repository, confirm in your shell that your login sees it:

```bash
gh repo view OWNER/REPO
```

If you changed `gh` accounts after connecting, run `/web-setup` once more.

Your plan can make the choice for you. On Team and Enterprise plans the Quick setup toggle starts off, and `/web-setup` stays hidden until an Owner switches it on. Until then, the browser connection is the route to use.

**Skip GitHub entirely.** Remote Control runs Claude Code on your own machine and lets you monitor it from a browser or phone. It is also the better fit for work that depends on your local configuration, tools or environment.